**Q: Deal Desk's `setup.sh` is described as idempotent, so re-running it leaves every resource exactly as it was, coordinator included. Correct?**

Not for the coordinator. In Anthropic's Deal Desk workshop, `setup.sh` is idempotent in that a second run reuses existing IDs instead of creating duplicates. The coordinator agent is the one exception: the script recreates it fresh at v1 every time. The reason is a limit in the Claude Managed Agents API, where `agents.update` cannot remove an existing `multiagent` block. Because v1 of the Deal Desk coordinator is the version without a sub-agent roster, the script creates the agent anew rather than updating the old one.